A consultant named Mateus has a mixed week ahead: two branches that clash, a module he restructured and a security check for a client. He wonders whether a line-commenting page is useful for anything beyond reading one commit.

The playground skill's diff review template, from the playground plugin in the GitHub repository anthropics/claude-plugins-official, gives five example topics. Git commit review covers a single commit diff with line comments. Pull request review spans multiple commits, with file-level and line-level comments. Code diff comparison shows code before and after refactoring. Merge conflict resolution shows both versions with annotations. Code audit is a security review with findings per line.

All three of Mateus's jobs appear among them. The clashing branches fit merge conflict resolution, the restructured module fits code diff comparison, and the security check fits code audit.